**Q: My documents are embedded and stored. I assumed I could hand the user's question to the vector store as a plain string. Is that how it works?**

Not in the RAG (retrieval-augmented generation) flow taught in the Claude Academy course "Claude with Google Cloud's Vertex AI". The query must first be converted into the same embedding space as the stored documents, meaning it becomes a vector of numbers that can be compared with theirs. The course's Python code passes the question to `generate_embedding`, the same function that it used for the document chunks:

```python
user_embedding = generate_embedding("What did the software engineering dept do last year?")
```

This is step four of five. The resulting `user_embedding` is what you pass to the vector store's search in the final step.